**Does using Claude in Excel, Chrome, or Slack count toward our Enterprise usage? Where would I see it?**

Yes, it counts. Four additional surfaces draw on a Claude Enterprise organization's usage alongside chat, Claude Code, and Cowork:

- Claude for M365, the add-ins for Excel, PowerPoint, Word, and Outlook
- Claude Design, which is in beta
- Claude in Chrome
- Claude Tag, which is Claude in Slack and also in beta

Each one shows up as its own product in Analytics, in the spend export, and in the Analytics API. That separation lets you see how much each surface contributes to the organization's total consumption.